**We never changed the API version. Can response fields still disappear?**

*Nobody here sets `anthropic-version`; we use the SDK for Anthropic's Admin API and let a bot bump dependencies.*

They can. Newer SDK and `ant` CLI releases send API version `2026-10-21` by default, and on that version certain responses leave out old fields with no error to tell you. Read the replacements:

| Area | Old | New |
| --- | --- | --- |
| RBAC groups | `roles` | `role_ids` |
| RBAC group members | `group_id` | `rbac_group_id` |
| RBAC roles | `name` | `display_name` |
| Rate limits | `group_type` | `group.type` |
| API keys | `workspace_id` | `scope` |
| Claude Enterprise Analytics per-user reports | `actor.email` | `actor.email_address` |
| Claude Enterprise Analytics activity summaries | `summaries` | `data` |

`scope` is more than a rename, since its values differ from those of `workspace_id`.